**One request shape for the first turn and for later turns**

An agent loop that lets Claude call tools from code can use the same request on every pass if the container argument is conditional: nothing is sent while `container_id` is still at its initial `None`, and the code execution container's ID is sent once it is known. In this Python code, `MODEL` is `"claude-sonnet-4-6"` and `ptc_tools` is the list of code-callable tools with the code execution tool added.

```python
request_params = {
    "model": MODEL,
    "max_tokens": 4000,
    "tools": ptc_tools,
    "messages": messages,
}
response = client.beta.messages.create(
    **request_params,
    betas=["advanced-tool-use-2025-11-20"],
    extra_body={"container": container_id} if container_id else None,
)
```

The Claude Cookbook (November 24, 2025) uses this beta messages API call for Programmatic Tool Calling (PTC).